Automatic context management does not remove Claude's context limits in every case. The feature needs code execution enabled, and it summarizes earlier messages as a conversation approaches the limit of the context window, the amount of information Claude can work with in a single chat. Rare edge cases may still encounter context limits. A very large first message is one example.